The `apiKeyHelper` setting in Claude Code names a command that supplies an API key, and the command has to follow a strict output format. It must print only the key to stdout. The key must be a single token of printable ASCII, up to 16,384 characters long. The command must exit with code 0. If it prints extra text such as a login banner, prints nothing, or exits with an error, Claude Code reports `Your apiKeyHelper script is failing`.